One handler that can serve a browser chat, Slack, Teams, Discord, Telegram, or WhatsApp, with only the adapter changed, is what Vercel's Chat SDK provides to a Claude Managed Agents research analyst. The app uses the session ID as the conversation ID, so each chat maps to a single persistent session. While a live feed lists tool calls such as web searches, session `event_deltas` previews carry the finished brief to the reader one token at a time. This is the `chat-sdk/` quickstart in claude-quickstarts, and it runs without any third-party credentials.